At a freight company, an internal tool asks Claude to copy values from a spreadsheet into 50 fields of a PDF form. The developer wrote it as an Agent Skill (a `SKILL.md` instruction file bundled with scripts), and the current version writes straight into the PDF. Four things can go wrong in an unvalidated run like this: Claude might refer to fields that do not exist, create conflicting values, miss required fields, or apply updates incorrectly.

The fix is an intermediate file. Under the plan-validate-execute pattern for Agent Skills, Claude records the intended updates in a structured `changes.json` file, and a script validates that file before any change reaches the PDF. The Skill's instructions then run in this order: analyze the form, create `changes.json`, validate it, apply the changes, and verify the output.